Keeping Claude Enterprise spend visible and inside chosen limits takes only a lightweight setup, by Anthropic's account, and a single admin can switch it on the same day. It combines model defaults with spend limits and threshold alerts. For visibility, it adds each teammate's spend, cost questions answered in natural language by Analytics Chat, and Analytics API reporting on usage and cost. Anthropic presents this setup in the webinar titled "Controlling Cost and Maximizing Value: Guidance for Enterprise Admins".